After a pilot project ends, an agronomist finds his mapping account cluttered with trial maps, unused forms and old uploads. He wants to know what Claude can remove for him. The GIS Cloud MCP server, listed as a plugin in the Claude marketplace, has deletion tools that include:

```
delete_map
delete_layer
delete_feature
delete_form
delete_table
delete_table_row
delete_bookmark
delete_file
```

By their names, these eight tools cover maps, layers, features, forms, tables, table rows, bookmarks and files. The trial maps fall under `delete_map`, the unused forms under `delete_form`, and the old uploads under `delete_file`. GIS Cloud's listing says the server follows a propose-confirm model, so the user approves every write and destructive actions are clearly flagged.